**Why skills are missing by default on Modal**

Anthropic's skills API accepts one credential, the environment key. A Sandbox that holds only a per-session secret therefore cannot fetch the agent's skills. That is the default situation in the Modal demo of `anthropics/claude-quickstarts`, which keeps the environment key in its webhook function and away from the agent. The session is not aborted over this. The in-Sandbox runner continues after logging `failed to download skill`.